**I set our Amazon Bedrock account's retention mode to `none` with the AWS CLI. That's one account-wide switch, so every endpoint is covered now, right?**

No. The `bedrock-runtime` and `bedrock-mantle` endpoints each keep their own data retention setting. When you set up an account to offer zero data retention (ZDR) on Claude models to end customers, you set the mode `none` separately for each endpoint. That mode makes Bedrock block any model that would store requests or responses.

This command changes the `bedrock-runtime` setting:

```bash
aws bedrock put-account-data-retention --mode none --region us-east-1
```

For `bedrock-mantle`, send the request under "Set account-wide data retention in a specific Region" in AWS's data retention guide, with the mode `none`. Do the step in each AWS region that you use, and only in accounts that have ZDR.